The `cold-start-interview` skill of the ip-legal plugin, in Anthropic's claude-for-legal repository, stores the user's practice setting in the practice profile on a `**Practice setting:**` line inside the `## Company profile` section. The approval matrix in the enforcement posture is then shaped to match that setting. The setting also controls matter workspaces: for private-practice settings the skill enables them (`## Matter workspaces` → `Enabled: ✓`), and for in-house users it leaves them off.